**Why might the Enterprise Frontier Safeguards application ask me for a selfie, and what else proves who we are?**

The government ID and selfie verify your identity, and you supply them only if you haven't already verified it in Anthropic's Verification Portal. The rest describes the company:

- **From Legal:** legal name and addresses; registration country, number and date; the majority owner, with any record of ownership.
- **From Finance:** at least one publicly available figure with its source. Revenue, valuation, funding raised or number of employees each qualify.

Enterprise Frontier Safeguards is in beta and is meant for established organizations that Anthropic can verify from public records. Send your requests to Legal and Finance early, because other teams hold most of the answers. Universities and public bodies give somewhat different details.